What should the second install be called? An engineer at a warehouse-robotics vendor needs a fresh link between Claude and the fleet dashboard while the old one keeps serving, and both will live in one cluster.

For an MCP tunnel in Claude Enterprise marked "This is a beta tunnel", the replacement takes the name `mcp-tunnel-3` in place of `mcp-tunnel` in each setup step and command. Its files go in their own directory. The engineer follows the Helm setup (or the Docker Compose setup) next to the old install, through the test tool call.

The name belongs to the new install only. Later, during cleanup, a removal command that names `mcp-tunnel-3` or runs in its directory acts on the new install. Commands for the old install use its own name, `mcp-tunnel` by default.